Dividing $410 by 200 pieces gives a per-unit figure that the supplier never quoted. Anthropic's claude-for-manufacturing plugin asks suppliers for a mandated response format so that buyers do not have to normalise prices this way. Its bid comparison is allowed to display such a result under the label *derived from a lot price, not quoted*, and ranking never uses it. On the bid record, the supplier-bid contract sets the unit price to null and preserves the lot price word for word, as in this sample break:

```yaml
unit_price: null
as_quoted: "$240 per lot of up to 100 pcs"
```